# Agents and Sessions in Google Cloud IAM

Claude Models on Google Cloud (Anthropic managed) controls access through Google Cloud IAM. Each API route requires one permission from the `claude.googleapis.com` service, written in short form as `resource.verb`. Three predefined roles bundle those permissions: `roles/claude.viewer` (Viewer), `roles/claude.user` (User) and `roles/claude.admin` (Admin).

Five permissions govern agents. Admin and User hold `agents.create` for `POST /v1/agents`, `agents.update` for `POST /v1/agents/{agent_id}`, and `agents.archive` for `POST /v1/agents/{agent_id}/archive`. The two read permissions extend to Viewer as well: `agents.list` covers `GET /v1/agents`, and `agents.get` covers both `GET /v1/agents/{agent_id}` and the version listing at `GET /v1/agents/{agent_id}/versions`.

That set has no delete permission, because an agent can be archived but not deleted. Sessions, environments and vaults differ on this point: each has an archive permission and a delete permission.

Sessions have six permissions. All three roles hold `sessions.get` and `sessions.list`, the latter authorizing `GET /v1/sessions`. Only Admin and User hold the other four: `sessions.create` (`POST /v1/sessions`), `sessions.update`, `sessions.archive` and `sessions.delete` (`DELETE /v1/sessions/{session_id}`).

The session archive permission reaches further than its name suggests. It authorizes `POST /v1/sessions/{session_id}/archive` for the whole session and also `POST /v1/sessions/{session_id}/threads/{thread_id}/archive` for one thread inside it. A principal with only Viewer can do neither, and a caller that lacks a route's permission receives an HTTP 403 error from Google Cloud.